**Changes that `updated_at` can miss on a Claude Tag channel**

`updated_at` records when a Slack channel object last changed in the Claude Tag API, a beta for Claude Enterprise organizations only, but two changes can leave it as it was. Attaching or detaching a Claude Tag Bundle doesn't move it by itself, so track attachments by checking where the Bundle is attached. It also might not move when a person changes the reply mode of a channel shared across workspaces of a Slack Enterprise Grid.